A bill of 1,500 cache read tokens, 7,500 1-hour write tokens and 2,200 5-minute write tokens comes from a Claude API prompt whose last cache hit is at token 1,500, whose last 1-hour `cache_control` block beyond that hit is at 9,000, and whose final `cache_control` block is at 11,200. Mixed-lifetime prompt cache billing names those counts `A`, `B` and `C`, and charges `A`, `B - A` and `C - B`. `A` is 0 without hits, `B` equals `A` without a later 1-hour block, and any `B` or `C` above `A` is a miss.